`max_items` is the single optional argument of the `anthropic_rbac_roles` data source in the Anthropic Terraform provider (public beta). Its type is Number, and it sets the maximum number of items that the data source fetches when it lists RBAC (role-based access control) Roles. Leaving it unset, or setting it to 0, fetches all items.

```hcl
data "anthropic_rbac_roles" "first_ten" {
  max_items = 10
}
```